**For an eval cost estimate, is average tokens per case enough? And do the grader's tokens count?**

The mean alone isn't enough, and yes, the grader's tokens count when a model does the grading. For a Claude eval, measure tokens per case from the rows of the pilot, the small trial run made before the full one. Each case's total is the app's input plus output tokens. If the eval is model-graded, add the judge model's input and output tokens as well.

Report the result as a spread, `min / median / max` per case, and not just an average. The spread shows how far cheap and expensive cases differ, and it supplies the low-high range that goes into the dollar estimate for the full run.